**Q: We edit Claude Docs together in real time, and some of us reach those docs from connected tools. I figured the IP allowlist only applies to the Claude chat interface, so those routes stay open from anywhere. Right?**

A: No, both routes fall under the allowlist. When a Claude Enterprise organization has IP allowlisting turned on, live editing and collaboration in Claude Docs work only from allowlisted IP addresses. The same restriction applies to accessing Claude Docs from connected tools. If a teammate needs to co-edit a doc or reach it through a connected tool, that access has to come from an address on your organization's allowlist. IP allowlisting is limited to Enterprise plans.